Custom metrics based on Datadog RUM (real user monitoring) are handled at `/api/v2/rum/config/metrics`, which takes `GET` and `POST`. A list of RUM applications comes from `GET /api/v2/rum/applications`. For aggregated results over RUM events, a request shaped like a log aggregation goes to `POST /api/v2/rum/analytics/aggregate`. The datadog plugin in Anthropic's claude-tag-plugins repository records these paths in the API reference of its `datadog-api` skill.

```
GET/POST /api/v2/rum/config/metrics    # custom RUM-based metrics
GET /api/v2/rum/applications           # list RUM applications
POST /api/v2/rum/analytics/aggregate   # same shape as log aggregation
```